A cost estimate that applies one percentage of base input price to cached tokens on every Claude model will be wrong for some of them. Claude Sonnet 4.6 and other models without a lower rate bill 10%. Claude Opus 5.6, Opus 5.5, Sonnet 5.6 and Sonnet 5.5 bill 5%, while Claude Fable 5.2, Mythos 5.2, Fable 5.1 and Mythos 5.1 bill 2.5%. This model-dependent charge is the prompt caching read price.